**Q: Which is the bigger bill in a `hillclimb` search, the test runs or the searcher itself?**

It can be the searcher. When Anthropic ran the Claude API skill's `hillclimb` command for its first tau2-bench retail search, the search's own tokens cost $228 USD and the evaluation runs cost $179 USD. Plan for both lines. As for the return, the search moved from Claude Opus 5 at the default effort to Claude Sonnet 5 at `low` with one prompt edit. Counting the agent's tokens alone, without the simulated user or the judge, cost per task went from $0.135 to $0.047 USD. At 10,000 conversations a month, that is about $1,350 USD before and $470 USD after.